`OTEL_LOG_MANAGED_SETTINGS` can be set through Claude Code's server-managed settings without the security approval dialog appearing. With a value of `1`, the variable adds the redacted `managed_settings.settings` attribute and the `managed_settings.resolved_sha256` digest to the `claude_code.managed_settings_resolved` OpenTelemetry event (v2.1.274 or later). No dialog is shown because the variable only adds your organization's own redacted policy to an event that your organization already receives.